**Which file receives the Sentry webhook in the autofix quickstart, and what does it send back?**

The route lives in `src/app.ts`. In the Sentry autofix quickstart for Claude Managed Agents, that file is the webhook route: it checks the signature, filters deliveries, and returns 202. A second file, `src/sentry.ts`, handles the webhook signature and the parsing of the payload.

If you are tracing why a delivery was rejected or ignored, those are the two files to read, `src/app.ts` for the route and its filtering and `src/sentry.ts` for signature and payload handling. Session work happens elsewhere, in `src/fixer.ts`, which runs one session per issue.